**What LetsFG does after a booking**

LetsFG's role continues once a trip has been bought. According to its listing in the Claude marketplace, the flight and hotel booking plugin does three things after booking: it tracks delays and cancellations, it sends the traveller rebooking options, and it checks the traveller's compensation. These follow the purchase that a LetsFG booking agent makes in the user's name.